A tech lead is planning a port of two OpenAI Agents SDK services. A chat widget re-sends its history on each turn, while a claims assistant picks conversations back up after redeploys. She needs to know what each becomes in the Claude Agent SDK for Python.

The widget uses `result.to_input_list()` and re-sends it, so the client holds history in memory. Its Claude equivalent is one open `ClaudeSDKClient`, with `.query()` called again on the same context.

The claims assistant uses `conversation_id`, which is stored server-side and survives process restarts. Its equivalent is `resume=session_id` in `ClaudeAgentOptions`, with the ID taken from `ResultMessage.session_id`. That mode survives restarts too, but the storage location differs: the transcript is written to local disk rather than to Anthropic's servers, so it is not durable across machines.